**Dedicated volume for persistent agent output**

A dedicated volume is the writable location to mount when the output of a Claude Code or Agent SDK agent should be fully persistent. Keep the volume separate from sensitive directories. The other writable options serve different needs: `tmpfs` mounts exist only in memory and are cleared when the container stops, and an overlay filesystem holds changes in a separate layer so that you can review them first.